**Q: What do I need in hand before pointing Claude Code at Claude Platform on AWS? And is the AWS CLI mandatory?**

You need three things in every case:

- An active Claude Platform on AWS subscription through AWS Marketplace
- A workspace in your AWS-linked Anthropic organization, along with its workspace ID
- Either an IAM principal permitted to invoke the Anthropic service, or an API key scoped to the workspace

If you choose SigV4 authentication, where requests are signed with AWS credentials, those credentials must also be available in your environment, in `~/.aws/credentials`, or through an attached IAM role. The AWS CLI isn't a general requirement. It is needed only for the SSO login flow.